A service account on Claude Platform is a named identity in your organization that isn't a person. Code acts as one when it authenticates to the Claude API through Workload Identity Federation, the method for CI and for servers or clusters with an identity provider. CLI sign-in with `ant auth login` differs on this point: code using that token acts as the person who signed in. Either way, the access token is scoped to one workspace.